A scheduled task, such as the one behind a morning digest, can keep running after its widget is gone from your Android home screen. That happens because the widget was cleared from view and still exists in Claude. This is the effect of dragging it to Remove. Actual deletion of a Claude-made widget (a Claude for Android beta for Pro, Max, and Ultra) uses "Delete widget" in the top menu of its page.